**Normalization of embeddings**

Normalization scales an embedding vector, the list of numbers that represents a piece of text, so that its magnitude is 1.0. According to the retrieval-augmented generation (RAG) lesson in Claude Academy's "Building with the Claude API" course, the embedding API typically performs this step automatically, which spares the developer the math. With the course's imaginary two-number embedding model, the vector [0.97, 0.34] becomes [0.944, 0.331] after normalization, and [0.30, 0.97] becomes [0.295, 0.955].